**What happens if I remove a model and nothing similar is left?**

*New admin here. If I delete a model from our Claude Desktop on third-party (3P) configuration and no other entry can stand in for it, do people's chats and tasks just stop?*

No, they carry on with the default model, which is the first entry in `inferenceModels`. In Claude Desktop 20.10192.0 or later, the app looks for a replacement of the same family that is the same version or newer. When none takes over, the work continues on the default model wherever that model runs, and users aren't asked first. That may mean a different region or gateway route than before. For example, a chat on a removed `eu.anthropic.` model could continue on a `us.anthropic.` default model.